**CQL search in the Confluence Cloud API**

CQL, Confluence's search query language, is available only in the v1 API; v2 has no search endpoint. The v1 endpoints that take a `cql` parameter include `GET /rest/api/content/search` and `GET /rest/api/search`. According to the confluence-api skill's endpoint reference in Anthropic's claude-tag-plugins repository, v1 search can be mixed freely with v2 reads, because the two versions return the same numeric IDs.